The `/wait` endpoint of NVIDIA OpenShell's policy API (v0.1.2) blocks on one proposal until the developer decides or the timeout expires.

```
GET /v1/proposals/{chunk_id}/wait?timeout=<seconds>
```

The timeout defaults to 60 seconds and is clamped to the range 1 to 300. On timeout the response is `status: "pending"` with `timed_out: true`. On approval it also carries `policy_reloaded: true|false`, which shows whether the local sandbox has already loaded a policy containing the approved rule. It is to be used instead of polling `/v1/proposals/{chunk_id}`.